Lucía is building an internal admin panel and wrote her parser on the assumption that a list call returns a bare array. Her code tries to loop over the whole response body and never finds the bot records that she expects.

The Claude API's List Service Accounts endpoint, `GET /v1/organizations/service_accounts`, returns an object with two fields. The `data` field is an array of ServiceAccount objects, one for each service account on the current page. The `next_page` field is either a string cursor for the following page or null when no results remain.

Lucía's fix is to iterate over `data` and to type `next_page` as a nullable string. When it holds a string, she passes it as the `page` query parameter. The call requires an OAuth access token with the `org:admin` scope and does not accept Admin API keys.